**What the sandbox sees for an `environment_variable` credential**

`environment_variable` is the credential type that Claude Managed Agents uses for API keys a job relies on. Inside the session's sandbox, the key appears as a placeholder. The real value is substituted at egress, meaning the point where traffic leaves the sandbox. Code the agent runs can therefore make authenticated calls while only ever handling the placeholder. These credentials are collected at session setup, together with MCP server credentials and repository tokens.